A cost accountant reads a count of stoppages in the morning report and wants to know whether someone counted the log or merely recalled it. In the `daily-production-report` skill of Claude for Manufacturing, Step 10 (Emit) answers him.

The step tells Claude to build a figures block first, in code, and to write from it. Every count, total, percentage and "N of M" is printed from a computation run in that session and listed in the block with its filter. The prose and tables quote the block, and nothing is retyped from memory. The skill names the error this prevents: "Thirty of the 39 events" written beside a log that holds thirty-one.

The block is required on every run, attended or not. It is part of the structured data behind the report, so he can check each number rather than take it on trust.